**Reader question: can a second product reuse our operator service account?**

*"We already bill customers through one OAuth app with Linked billing. We're registering a second app for a new product. Can both apps share the service account we set up the first time?"*

No. In Linked billing, a Claude Platform beta that lets customers pay for Claude usage in your product from their own Claude organization, each OAuth app needs an operator service account that is not already the operator of another app. Create a new service account with its federation rule, open the new app's **Client authentication** tab in the Claude Console, select the account under **Operator service account**, and click **Save**. You need the Admin role in your organization to do this.

A service account is a non-human account in your Claude organization, and it is the identity your back end uses when it calls the Claude API. The operator role carries weight because no other account can bill that app's linked customers. The operator can bill along two routes:

1. It calls with its own credential and names the customer's user profile.
2. It calls through the customer's own OAuth access token. That token counts as the operator service account, yet it can bill only the customer it belongs to.

Do not free up the existing account by swapping the first app's operator. After customers have linked, replacing an app's operator stops their OAuth tokens from billing. Archiving the operator is more severe and halts all billing as that app. Leave the first app's operator in place and give the second app a fresh account.